The "Copy/Paste Validation Commands" in the Zoom plugin's webhooks runbook (Anthropic's knowledge-work-plugins repository) test a Zoom webhook endpoint from the shell:

```bash
curl -sS -i "https://your-domain.example/webhook"
pm2 logs your-service --lines 100
curl -sS -i "https://your-domain.example/health"
```

The first checks reachability, with the URL replaced by the real webhook route. The second shows service logs while test events are sent, and should be swapped for the runtime in use (pm2, docker or systemd). The third is a health check, if one is available. The runbook expects an endpoint reachable over HTTPS, events appearing once, and consistently 2xx responses.